The Code with Claude Code of Conduct, enforced by Anthropic at the 2026 conference, treats several kinds of conduct toward property, substances and venue rules as unacceptable. Participants may not destroy or vandalize personal property, venue property or conference materials, possess any illegal substance, have open alcohol containers outside designated areas, or be excessively intoxicated. Smoking or vaping outside designated areas is also listed. So are unlawful acts, behavior that violates venue rules or staff instructions, and unauthorized photography, recording or streaming of sessions marked as confidential.